**I've built plenty of voice agents and often go straight to the API. With the Vapi plugin, do the approval and AI disclosure rules vanish if Claude skips the connector? And what about recordings?**

The plugin's skills address both cases. According to the Vapi plugin's Claude marketplace listing, calls through the Vapi connector need your approval and open by saying an AI assistant is calling on your behalf, and the skills tell Claude "to do the same for direct API calls". The skills also tell Claude to let people know when a call is recorded. Note the difference in wording: the listing states approval and disclosure as properties of connector calls, while for direct API calls it describes them as instructions that the skills give to Claude.